The Step 6 parity referee in Run 1 of the Claude Code Migration Kit, which compared the TypeScript port of toml 0.10.2 with the Python original, shipped 2 bugs of its own before the port showed any. One was whitespace differences in the comparator; the other was JSON.stringify silently converting NaN and -Infinity to null. The lesson added to the kit's README is to debug the referee before believing its verdicts, because 12/12 "diverge" usually means a broken referee, not a broken port.